**The embedding model with a claimed 17% advantage**

A 17% performance gain over alternatives, a figure attributed to Voyage AI itself, and state-of-the-art results on general-purpose corpora were the two claims attached to one embedding model in a July 2, 2024 test answer. The model recommended there was Voyage AI's voyage-code-2. The answer belonged to the evaluation set of the Claude Cookbook's RAG (retrieval augmented generation) guide. The 17% number is the vendor's own comparison as of that time.